**Seven hours saved per week at Money Forward**

Seven hours per week was the average time each engineer reported saving in an internal Money Forward survey of early adopters. Three other figures accompany it in Anthropic's case study: adoption by more than 80% of the company's engineers, daily use by over 70%, and a code acceptance rate above 90%. All four numbers describe Money Forward's use of Anthropic's coding tool, Claude Code.